An engineer building a live-captioning overlay has subscribed to a participant's camera in Zoom and asks where in her program the pictures will show up. With the Zoom Meeting SDK for Windows, they go to a delegate, a class she writes that derives from `IZoomSDKRendererDelegate` and passes to `createRenderer`. The zoom-meeting-sdk-windows skill's example overrides three methods:

```cpp
class ZoomSDKRendererDelegate : public IZoomSDKRendererDelegate {
public:
    void onRawDataFrameReceived(YUVRawDataI420* data) override {
        if (!data) return;
        // process the frame
    }

    void onRawDataStatusChanged(RawDataStatus status) override {
        std::cout << "Raw data status: " << status << std::endl;
    }

    void onRendererBeDestroyed() override {
        std::cout << "Renderer destroyed" << std::endl;
    }
};
```

Her processing goes in `onRawDataFrameReceived`, where each frame arrives as a `YUVRawDataI420` pointer; the example returns early when that pointer is null. The other two methods only print a message in the skill's version.